Prompt templates in a routing workflow for video scripts are full script generation prompts, one per genre, and each contains a "TOPIC" placeholder for the user's subject. The routing workflow, built with the Claude API, picks a template according to the genre assigned to the topic. The educational template might ask Claude to "develop a clear, engaging script that transforms complex information into digestible insights using relatable examples and thought-provoking questions."